**Checkpointing: what inactivity does to a code execution container**

Checkpointing is how the Claude API code execution tool treats a container that has gone quiet. It occurs after about 5 minutes without activity, and it does not discard the container. The next request that supplies the container's ID in the top-level `container` parameter restores it. One condition applies: that request has to arrive within 30 days of the moment the container was created, since an expired container is not reusable.